**Holding back eval output that contains an impossible zero**

Stopping is the right response when results about to be shared from a Claude app eval include a zero where none should be possible, such as a `cost_usd` of `$0.00`. The same scrutiny applies to each metric in each row: the value has to exist, and it has to be believable. It makes no difference whether the destination is a chat message, `metrics.md` or `report.html`. This pre-presentation review is the sanity check that prevents trusting a zero.